**Q: Some of my Claude Code skills barely matter, but I don't want to switch them off. Can they take up less space so the important ones keep their descriptions?**

Set those low-priority skills to `"name-only"` in the `skillOverrides` setting. They then appear in the skill listing, the names and descriptions that Claude Code loads into context, with no description attached. For a skill called `deploy`:

```json
{
  "skillOverrides": {
    "deploy": "name-only"
  }
}
```

The characters saved become available to other skills under the listing's budget. Descriptions carry the keywords that Claude matches against your requests, so choose entries whose descriptions you can spare.